Adding the advisor tool to a Claude API request does not guarantee that the executor, the model answering the question, will use it. Anthropic's GPQA Diamond runs of October 7, 2026, gave Claude Haiku 5.5 and Claude Sonnet 5.5 a Claude Opus 5.5 advisor through the tool, with no prompt requesting consultations. Neither model called the advisor on a single question. The pairings finished 0.5 points (Claude Haiku 5.5) and 1.0 points (Claude Sonnet 5.5) above the same executor alone, differences that fell within run-to-run noise.